**True or false: claims heard while retiring an MCP tunnel install**

Each statement concerns a Claude Enterprise MCP tunnel served by several installs, meaning clusters or hosts that each run the tunnel stack.

**"Removing an install takes the connectors with it."** False. The tunnel and its connectors remain. When the departing install is the last one, though, the right action is to remove the tunnel.

**"Every removal involves moving the certificate authority (CA)."** False. The move is required only when the first Docker Compose host is removed and added hosts that use its certificate are kept.

**"All CAs of the departing install can be revoked."** False. Leave each CA recorded for a remaining install or added host, and any new CA that one of them still has to move to. The Owner receives only the departing install's other fingerprints, to match and revoke under **Certificates**. A mistaken revocation makes requests fail immediately on any install that uses the CA, until an Owner adds it again or you replace it.

**"An Owner revokes the setup token as well."** True, if the install got one. The Owner finds it by name on the tunnel's page, along with the install's own connect token.

**"A shared connect token is revoked with the rest."** False. Keep it through the last step, then replace the connect token on the install that shares it.

**"Leftover credentials are harmless once the install is stopped."** False. Deleting them keeps a new install from using the CA again. Delete them on the departing install only, with its own cluster context, name and directory.

**"Backups of those credentials go immediately."** False. A backup is deleted when no install uses the CA.